**Why `/init` and `/doctor` still work with bundled skills disabled**

*I set `CLAUDE_CODE_DISABLE_BUNDLED_SKILLS=1`, yet I can still type `/init` and `/doctor`. Did the variable fail to apply?*

That is the expected behavior in Claude Code. The variable removes bundled skills and bundled workflows, but it does not take built-in commands away from you. With it set to `1`, built-in commands such as `/init` remain typable while being hidden from the model.

`/doctor` also remains typable, like the built-in commands. Hiding it takes a different environment variable, `DISABLE_DOCTOR_COMMAND`. To confirm that your shell holds the value you set, print it on macOS, Linux, or WSL:

```bash
echo $CLAUDE_CODE_DISABLE_BUNDLED_SKILLS
```